**Q: One good backtest doesn't convince me of anything. What does TextToQuant offer for checking robustness and overfitting?**

TextToQuant, the backtesting plugin in the Claude marketplace, lists four ways to stress test a strategy from Claude: parameter sweeps, walk-forward tests, multi-asset checks and an overfitting verdict. The two measures that its listing names for the overfitting verdict are Deflated Sharpe and PBO. These checks come in addition to the graded report that the plugin returns for a backtest, which carries honesty flags for zero fees, missing stops and a thin sample.